Getting a Ruby project ready for Claude in Microsoft Foundry begins with the Anthropic SDK:

```bash
bundle add anthropic
```

If the app will sign in through Microsoft Entra ID, the client needs a source of tokens, and the app supplies it by passing in a token provider. Anthropic's documented Ruby provider draws on the Azure CLI for those tokens. Using it without the Azure CLI installed leaves its requirement unmet.